A table that would appear on a house-style page becomes a list, one line for each row, when Anthropic's small-business plugin delivers to Canva, and charts, images and links are dropped altogether. The reason, as the plugin's `artifact-style.md` guide states it, is that a Canva Doc supports nothing beyond headings, paragraphs, bold, italics and lists.